A wholesale bakery's dashboard lets managers ask for totals and averages over a sales spreadsheet. The developer pastes the whole CSV into each prompt for Claude Sonnet 5, and the sums often come back wrong.

Anthropic tested that approach with 25 aggregate questions over a 1,862-row CSV, using exact-match grading against answers computed by pandas. With the data in context, Claude Sonnet 5 answered 6, 7, and 7 of 25 correctly across three runs, a mean of 26.7%. Thinking was disabled in these runs because the in-context approach could not complete at the default. They also used a 4,000-token output cap and no prompt caching.

The alternative in that comparison keeps the rows out of the prompt. The CSV is uploaded through the Files API, and the request uses the code execution tool, `code_execution_20260120`. That is the arrangement for the bakery to test on its own questions.